While refactoring a Ruby garden-care chatbot, a developer moves a line that adds a follow-up question into a block-based loop. Afterward, the turn's assistant reply and tool result are missing from the history, though the same line caused no trouble before.

Placement decides the outcome in the Ruby SDK's tool runner, the beta helper that runs tools and records the conversation. Code takes over message history when, from inside an `each_message` or `each_streaming` block, it reassigns `runner.params[:messages]` or calls `feed_messages`. Taking over means the runner does not append that turn's assistant message or tool results, and the developer must keep the conversation valid.

Calling `feed_messages` between `next_message` calls does not take over. The turn is already appended when `next_message` returns, so this arrangement adds the follow-up and leaves history with the runner:

```ruby
message = runner.next_message
runner.feed_messages({role: "user", content: "Also check Boston."})
runner.run_until_finished
```